Sorting the leftover failures of a Claude-powered app can leave a few cases without a home: the fact was present and reached, the grade was fair, the harness worked, and reruns agree. Squeezing them into one of the five root-cause categories would hide what they suggest, which is that the limiting factor for those cases may lie outside the artifact under edit. The move in `/claude-api hillclimb` is to offer the user the option to change target.